Priya designs the systems behind a lender's risk decisions. Her worry is that the same company gets judged one way in one database and another way in a second, and she wants to know what a risk plugin for Claude bases its consistency on.

Dun & Bradstreet answers this in its listing for the D&B Risk Analytics plugin in the Claude marketplace. It points to two things working together: verified risk data and policy-driven logic. The data is anchored in the D‑U‑N‑S® Number, which Dun & Bradstreet calls the global standard business identifier. In the company's words, the two "provide the foundation for consistent decisioning across systems of record and scalable risk operations in regulated environments." These are Dun & Bradstreet's own claims, and the D‑U‑N‑S® Number is the anchor they name.